**Contributing insights on measuring Claude Code's return on investment**

Someone with an improvement or an additional insight about measuring return on investment (ROI) for Claude Code can open an issue or a pull request (PR) on anthropics/claude-code-monitoring-guide, whose README welcomes both. That same README attributes the material to real-world implementation experience and credits its author, Kashyap Coimbatore Murali. The work he or she would be contributing to is the Claude Code ROI Measurement Guide.